A data engineer named Tobias has a script that stops table-dropping shell commands. He registered it only for commands that run while a skill loads. In auto mode he then watched Claude Code run one of a skill's commands a moment after loading, and his script never saw it.

Two hook events are involved. `PreSkillShellCommand` (Claude Code v2.1.332 or later) fires before an injected command, a shell command that runs while a skill or command loads. In auto mode, an injected command that would otherwise need approval doesn't run during loading. Claude can run it afterward as a tool call, and that fires `PreToolUse`, not `PreSkillShellCommand`.

Tobias should keep the script registered on both events. `PreToolUse` alone misses injected commands, and `PreSkillShellCommand` alone misses the later tool call. When one script returns JSON for both events, it leaves `hookEventName` as `PreToolUse`.